Network secrets, the API keys and tokens stored on a Claude Code cloud environment and attached to requests by Anthropic's agent proxy, are available on Pro, Max, Ultra, Team, and Enterprise plans. They exist only in Anthropic-hosted cloud environments; a self-hosted environment doesn't have them. Because requests leave from Anthropic's network, the API has to accept connections from the internet. An organization that uses customer-managed encryption keys can't save network secrets.